An operator who wants to stop agents from launching dynamic workflow runs on a self-hosted Claude Managed Agents server faces a side effect. Once the feature is off, agents that have workflows are unable to start sessions, which is a wider loss than the runs alone. Workflow runs are on by default. The switch that controls them is `workflows.enabled`, which starts at `true` and turns the feature off at `false`; the matching environment variable is `CMA_WORKFLOWS__ENABLED`.